An indie game studio writes its village characters' dialogue at play time with Claude Sonnet 5, and a second Claude model generates the quest text. The producer is laying out next year's patch schedule and asks the backend programmer how long each model can be counted on. His only record so far is a calendar reminder with a date that he half remembers.

What the producer needs are Anthropic's retirement commitments, and Claude Platform records them for every Claude model on the Model deprecations page, https://platform.claude.com/docs/en/about-claude/model-deprecations, alongside each model's lifecycle status. The programmer can read both for the dialogue model and the quest model in one visit. For Claude Sonnet 5, released June 30, 2026, the status is Active (legacy) and retirement is not sooner than June 30, 2027. That wording marks the earliest possible date, not a scheduled shutdown day.